A smart-home app insists that Claude answer every voice command by calling its device-control tool, so it forces the call with `tool_choice`. For ambiguous commands such as "make it cozy in here," the developer expected some reasoning ahead of the call and finds none in the logs.

Nothing is broken. Adaptive thinking normally lets Claude decide, request by request, whether to reason, and in a tool loop it can think before the first call, after any result, or not at all. A forced call is an exception: when `tool_choice` forces a call in the Messages API, the response starts with that call and contains no thinking. If reasoning before the action matters, the call can't be forced on that request.

One more check belongs on the list before the app changes models: some Claude models reject forced tool use.